# Tabletop drill: stop the change or let it through?

This exercise trains the people who administer a Google Cloud Storage bucket serving as customer-owned storage for Enterprise Frontier Safeguards (beta). The bucket, its Cloud KMS key, roles and grants came from the Terraform file `customer-bucket-setup-gcs.tf`. The facilitator reads each card, and the group calls "stop" or "allow."

**Card A. A key administrator wants to disable one old key version for a day, as a trial.** Stop. Objects become unreadable when the key or its versions are disabled or destroyed, and also when the key's grant to Cloud Storage is removed. Switching the bucket to a different default key is barred too.

**Card B. A teammate uploads one of the team's response files under `review-responses/`, inside the folder named after the Anthropic organization ID.** Allow. Response files in that location are the sole exception to the rule protecting the folder.

**Card C. The same teammate moves a neighboring object in that folder to make browsing easier.** Stop. Other objects there may not be moved, changed, deleted or added.

**Card D. An engineer suspects drift in a grant and types `terraform apply -replace=...` for it.** Stop. Running `terraform taint` on a grant is no better, and deleting `prevent_destroy` from the file is the third forbidden Terraform action.

**Card E. A cost reviewer proposes a lifecycle rule that deletes objects, with versioning turned off.** Stop on both counts.

**Card F. Someone removes a label that looks unused.** Stop. The file's rules, roles, grants and labels remain as created.

Every "stop" traces to one warning: changes to what the file created can lose data or end Anthropic's access to the bucket.